**Eight thousand old reference articles to check against current sources: one call at a time?** I planned to loop over them with Claude's web search, since I assume batches only handle plain prompts.

That assumption is wrong. On the Claude API, every server tool supports batch processing. Server tools are the ones Anthropic runs for you, such as web search and web fetch, where the API executes the call and puts the result in the response.

Your project is one of the common batch workloads: checking a large set of documents against current sources. Two others come up often, namely enriching a dataset with information from the web and running analysis code over many files.